**Finding out which environment changed, and how**

When someone edits an environment, the Claude Compliance API activity feed keeps a record that names the actor, identifies the environment by tagged ID in `environment_id`, and breaks the edit into field-level changes in an array called `updates`. The record may also include `id`, `created_at`, `organization_id` and `organization_uuid`, all of which are optional. This record is the `EnvironmentUpdated` object, whose activity type is `environment_updated`, and the feed that lists it is read with this request:

```
GET /v1/compliance/activities
```